**Why a classic project's URL doesn't give the ID for tagging**

Copying the ID from the browser address bar gives the wrong identifier when a claude.ai project bundles chats, which makes it a classic project. To set or read its project tags (labels such as `cost_code`) through the beta Claude Enterprise Admin API, fetch the ID from the Analytics API, the Compliance API or a CSV export in claude.ai. The correct identifier begins with `claude_proj_`.